**Worked example: a billing admin's tasks on Claude Enterprise**

Priya holds a custom role with the Billing permission set to "Can manage" in a sales-assisted Claude Enterprise organization that isn't billed through AWS Marketplace. Like an Owner or Primary Owner, she can set spend limits, a capability that exists on both self-serve and sales-assisted plans.

**Setting limits.** In Organization settings > Usage she sets an organization limit of $20,000, the maximum for all usage combined, and an individual limit of $500 for Marco. The limits are hierarchical, so Marco can't exceed either one, whichever is lower. He stops at $500 even if the organization has spent only $9,000.

**Checking spend.** The same page shows her month-to-date spending for each member and the current spend limit status. A self-serve organization would also see its credit balance there.

**Reading the trend.** The chart in the "Blocked by a spend limit" section shows time at limit per active seat this month for all members and for power users, the top 10% by spend. It plots prior months and forecasts the current one. It also calls out the group or limit type with the most time at limit, and Priya sees that her most engaged users need headroom. Without leaving the page, she can raise a seat type's default or increase the limits of the members who reached it.

**Updating invoice details.** Her role also lets her change the purchase order (PO) number and invoice recipients in Organization settings > Billing. The new PO number applies only to invoices issued afterward. A colleague who sees those fields as read-only must ask an owner or the Anthropic account manager, and AWS Marketplace plans lack the settings.